A freelance developer maintains integrations for several clients, among them a florist and a gym chain, each in a different language. Every project looks up Claude models while opting in to a beta feature, and every project needs the same fix after upgrading.

In the SDK versions for Claude API version `2026-10-21`, the non-beta Models methods no longer accept `betas` (`Betas` in C# and Go, `.addBeta()` in Java). Beta headers are sent by calling the same methods on the beta client:

- Python, TypeScript and Ruby: `client.beta.models`
- C# and Go: `client.Beta.Models`
- Java: `client.beta().models()`
- PHP: `$client->beta->models`

The return type changes as well. Beta methods give `BetaModelInfo` where non-beta ones give `ModelInfo`. In Ruby, those are `Anthropic::Beta::BetaModelInfo` and `Anthropic::ModelInfo`. Type declarations in the calling code need updating to match.